While debugging an automation run, Tomás finds a mouse click in his logs and cannot tell where the request came from. Did the model ask for it itself, or did something acting for the model ask? The Claude Messages API records this on each tool-use block of the computer toolset, the set of screen, mouse and keyboard actions whose blocks carry `toolset_name: "computer"`. The field to read is `caller`, of type `ToolUseCaller`. It states "Which party invoked the tool call: the model directly, or a server tool on its behalf." The same field appears on `ComputerLeftClickToolUseBlock`, `ComputerScrollToolUseBlock`, `ComputerScreenshotToolUseBlock` and the other computer blocks, next to `type`, `id`, `input`, `name` and `toolset_name`. Tomás adds `caller` to his log line so that every recorded action shows which of the two parties invoked it.